The `replicaCount` key under `gateway` defaults to 2 in the Helm chart for a Claude Enterprise MCP tunnel, where each pod runs a tunnel client and the proxy. It matters most for an additional install of a tunnel that already exists. All installs together should stay at three tunnel clients or fewer, so beside a default install the new one has room for one:

```yaml
gateway:
  replicaCount: 1
```

The new `values.yaml` otherwise repeats the tunnel's ID, domain, and routes.